`kms:ViaService` is the condition that restricts how the verify, transcripts and review roles use the KMS key of a customer-held Amazon S3 bucket under Enterprise Frontier Safeguards (EFS) on Claude Platform. Each role is granted `kms:GenerateDataKey` and `kms:Decrypt` on the key, `RetentionKey` in the CloudFormation template, but only for calls made through S3.

```yaml
- Sid: EncryptAndDecryptThroughS3
  Effect: Allow
  Action: ["kms:GenerateDataKey", "kms:Decrypt"]
  Resource: {"Fn::GetAtt": [RetentionKey, Arn]}
  Condition:
    StringEquals:
      kms:ViaService: {"Fn::Sub": "s3.${AWS::Region}.${AWS::URLSuffix}"}
```